A graduate student named Tomás has been editing analysis scripts directly on main all afternoon. His lab reviews code through pull requests, so he needs his changes moved to a branch, recorded, uploaded and submitted.

The `/commit-push-pr` command in the commit-commands plugin, from Anthropic's anthropics/claude-plugins-official repository, covers that sequence. Based on the current changes, it tells Claude to carry out four steps:

1. Create a new branch if on main.
2. Create a single commit with an appropriate message.
3. Push the branch to origin.
4. Create a pull request using `gh pr create`.

The first step is conditional. Because Tomás is on main, the instruction to create a new branch applies to him. The second step asks for one commit, so his afternoon's edits would be recorded together under a single message.